A teacher who builds tools for her school's tutoring program finds that a stored lesson outline reads differently from last week. She wants to learn when it was changed and by whom.

The time is on the memory itself. In the Anthropic Terraform provider (public beta), the `anthropic_beta_bedrock_memory` data source represents a memory, a text document at a path inside a memory store. Its read-only `created_at` attribute says when the memory was created, and `updated_at` says when it was last changed. Both are RFC 3339 timestamps.

Finding the author takes one more step. The data source's `memory_version_id` attribute references the memory version that holds the current content. She looks up that version and reads its `created_by` field, which tells her who made the change.